What exactly is the agent told when each session begins? Priya, a technical writer documenting her company's Claude Managed Agents deployments, needs the wording of those opening instructions for an internal handbook.

She can read it with the Anthropic Terraform provider's `anthropic_beta_deployments` data source. A deployment's `initial_events` are the events sent to each session immediately after creation, and a `user_message` among them carries a list of content blocks: `document`, `image` or `text`. The text block sits at this path:

```
items.initial_events.user_message.content.text
```

It has a single read-only String attribute, also named `text`, which holds the text content. The name therefore appears twice, once for the block and once for the string inside it, so the wording Priya wants is at `content.text.text`. The provider is in public beta, and breaking changes may require configuration updates.